**Going up Claude's effort ladder, which single step adds the most tokens? I want to know where the cliff is.**

In Anthropic's test, it was the last step, from `xhigh` to `max`. Over three runs of one prompt on Claude Opus 5.5, `xhigh` produced 655–722 output tokens and `max` produced 3,352–6,835, about 5–10 times as many. Thinking tokens climbed from 234–275 to 2,958–6,427.

Effort controls how many tokens Claude spends on a response, so the top level costs much more. Use `max` only where you measure a gain: send real requests from your app at both levels, read the answers, and compare. Your counts will depend on the prompt and model, and not every Claude model offers `xhigh` and `max`.